**Which Claude Tag settings levels carry no identifier**

Four of the six levels that a Claude Tag channel setting can come from carry identifiers in the beta Anthropic Terraform provider: the channel, grid channel, parent channel and workspace levels. The remaining two are nested objects for which no attributes are documented. This holds under `sources.enabled`, `sources.environment_id` and `sources.guest_policy` of the `anthropic_beta_claude_tag_slack_channel` resource alike. The two levels without attributes are named `default` and `slack_default`:

```text
sources.guest_policy.default
sources.guest_policy.slack_default
```